**Q: Typing the Claude Compliance API's memory activities. Can I treat `memory_version_id` as optional everywhere?**

No, it differs by activity type. On `platform_memory_version_redacted`, which `GET /v1/compliance/activities` returns when a historical version of an agent memory document was redacted, three ID fields are required:

- `memory_id`: tagged ID of the memory the version belongs to, e.g. "mem_01HX..."
- `memory_store_id`: the memory store's ID
- `memory_version_id`: tagged memory version ID, e.g. "memver_01HX..."

`workspace_id` is optional on this activity and can be null.

On `platform_memory_updated`, which records a change to a memory document's content or path, `memory_version_id` is optional and nullable. Type it as a required string for the redaction activity and as optional for the update activity.